Checking whether a prompt has enough detail comes down to four questions, by Anthropic's account. Are the constraints clear (word count, format, timeline)? Is the relevant context there (audience, goal)? Does it name the output structure wanted (table, list, paragraph)? Are requirements or restrictions stated (dietary needs, budget limits, technical constraints)? Anthropic gives these four categories as its answer to "What makes a prompt specific enough?" in the article "Best practices for prompt engineering for 2026."